`invalid_tool_input`, `unavailable` and `too_many_requests` are the `error_code` values that the Claude API's tool search tool returns inside a `tool_search_tool_result_error`. The first flags bad search input, such as a malformed regex or a pattern past the 200-character limit. The second means the search couldn't run, for example after a timeout or with the service unavailable. The third signals that the rate limit for tool search operations was exceeded. A fourth value, `execution_time_exceeded`, is defined by the API, but tool search doesn't return it; timeouts appear as `unavailable`.